Memory stores attached to a session receive a partial final sync when a self-hosted Claude Managed Agents (beta) worker is canceled. The worker, which is the process that runs the session on your host, uploads files that are new or changed and then removes the local store directories. Deletions are not sent at this point. A memory that the agent deleted therefore remains in the store, except when an earlier sync had already deleted it there.